What did this identity touch in the last 30 days? Which hosts talked to this address? Questions like these arise early in an incident, and Anthropic's Michael Moore suggests choosing the 10 that would need answers in the first hour and timing each one as things stand today. That exercise starts a longer effort to make log data complete and accessible, extending earlier Anthropic advice on central collection, retention well beyond 90 days and read-only agent access. Moore calls the project "Build observability that agents can use."